**Same failure with a fresh setup token**

An operator of a Claude Enterprise MCP tunnel gets a fresh token from an Owner (Owner or Primary Owner), stores it on Helm, runs setup, and sees the identical failure. That outcome goes to the Anthropic account team. Had setup passed, the last action would have been revoking the token. On Docker Compose the storing action drops out, since the token is pasted at a prompt. This get, store, run, revoke sequence is how a missing or failing setup token is replaced. Research preview tunnels can use it from release 3.0.0 on.